Heidi has Claude Code review code as well as help write it. Co-founder and CEO Dr. Thomas Kelly said in Anthropic's "The Claude Code guide for startups" (August 20, 2026): "We run automated code reviews against our vetted technical and compliance frameworks, flagging critical issues and routing suggested changes to the right reviewers before anything ships."